Some model changes in Claude Code happen without anyone asking for them. When Claude Code changes the session's model itself, as in an automatic fallback, a `PostModelSwitch` hook sees `"source": "auto"` with `requested_model` equal to `null`. When a session is resumed and its model comes back, the hook sees `"source": "resume"`, and `requested_model` contains the restored saved setting. These two values extend the `"command"`, `"picker"` and `"sdk"` values that describe requested switches. The `PostModelSwitch` event, which fires after the model has changed, needs Claude Code v2.1.251 or later.